**Tasks covered by Claude's PDF support on Amazon Bedrock**

PDF support in Claude on Amazon Bedrock handles a range of document processing tasks. Claude can extract and summarize key information from a PDF and answer specific questions about its content. It can also analyze how a document is structured and formatted. Multi-page documents are processed efficiently, and PDFs that contain both text and images are supported.